Product descriptions for a furniture marketplace are written by a Claude agent, and a staff member reads each one against a paper checklist: dimensions included, materials named, tone consistent with the brand. The developer has begun scripting her own grader to take over that chore.

Before finishing the script, she should look at outcomes in Claude Managed Agents. The product lets a developer define outcomes, and those definitions come with evaluation hooks and configurable success criteria. This suits her case because the checklist is already a statement of what success means for a listing. She can express it as the success criteria of an outcome and use the evaluation hooks in place of a separate homemade grader.

The Define Outcomes documentation, under `https://platform.claude.com/docs/en/managed-agents/` on platform.claude.com, covers outcome definitions, the evaluation hooks and how success criteria are configured.